Gabriel, a systems administrator at a game studio, is making a table of which teams can edit a Claude artifact and which can only look. His first draft shows the art team in both columns.

That overlap is expected. A `claude_artifact_sharing_updated` activity in the Compliance API feed (GET `/v1/compliance/activities`) lists admin-managed groups by `rbac_group_…` identifier in `read_group_ids` and `write_group_ids`, with `previous_read_group_ids` and `previous_write_group_ids` for the state before the change. Edit access implies view access, so every write group also appears in the read list. Subtracting in Python yields the groups granted view only:

```python
view_only = set(activity.get("read_group_ids", [])) - set(activity.get("write_group_ids", []))
```

The after-change lists reflect standing grants. They are populated on every sharing update for an artifact shared with groups, not only when a group grant changed, so spotting a change requires comparing with the `previous_` lists.